Texas franchise tax reaches corporations, LLCs and LPs, though with different no-tax-due thresholds, according to Anthropic's corporate-legal plugin. California supplies a second example there, contrasting a corporation's Statement of Information cadence with an LLC's. Both illustrate why the entity-type discipline used for Delaware applies wherever filing regimes split by type, and why a jurisdiction's reference table needs entity type as an index rather than state alone. The requirement is part of the entity-compliance skill.